**Q: In the investment-banking plugin's deal-tracker skill, Diligence comes after IOI and before Final bids in the stage list, correct?**

Correct. The deal-tracker skill in Anthropic's anthropics/financial-services repository uses eight deal stages in a fixed sequence: Pre-mandate → Engaged → Marketing → IOI → Diligence → Final bids → Signing → Close. IOI (indication of interest) is the fourth stage, Diligence the fifth and Final bids the sixth. The sequence opens with Pre-mandate and Engaged, and it ends with Signing followed by Close. Claude records one of these stages for each deal in the skill's Deal Setup step, and the weekly pipeline summary totals active deals by stage.